**Security review flagged `javascript_exec`. It only runs inside a tab, so what could it leak?**

Whatever the page contains. In Claude's browser toolset, which is in beta in the Python and TypeScript SDKs, `javascript_exec` runs a script in the page, and that script can send the page's content to any address the browser is able to reach.

So the network boundary has to come first. Egress rules are limits on the browser's outbound connections, and they should allow only the hosts the task needs. Until they are in place, keep the member disabled, which is its default.

A URL policy doesn't replace them, since it inspects only the URL in a `navigate` call. With a hosted browser, the provider controls egress and your own policy doesn't apply, so find out what that browser's network can reach.